When a database-migration copilot on Claude Fable 5.1 borrows Claude Opus 5 for one step, its developer forks the conversation and afterwards discards the fork, fearing that a foreign turn would spoil the main thread.

The fork is unnecessary. Claude Opus 5 cannot read Claude Fable 5.1's thinking blocks (reasoning replayed from earlier turns), so the Claude API leaves them out of that call, but it never edits your `messages` array. Keep one intact history, and on returning to Claude Fable 5.1 every block is read again: those from before the switch, Claude Opus 5's own, and those minted afterwards.

Observed through four turns, a Claude Fable 5.1 block minted after the older model's turn was valid, and the chain of Claude Fable 5.1 blocks was unaffected by the turn in between. The condition is that the client removes nothing.